Mateo started a bicycle repair business and has strong views on hiring apprentices. He wants to post them on LinkedIn under his own name, without polished anecdotes that never happened to him. For this there is `linkedin-founder-point-of-view`, one of the 12 skills in the LinkedIn Posts Skills - Automations.app plugin on the Claude marketplace. As the listing describes it, the skill drafts an evidence-led thought-leadership post, one that presents the author's professional viewpoint, for a LinkedIn personal profile. The material comes from the author's real experiences or from clearly attributed opinion. Mateo's years of training apprentices count as the first kind of material. Any view in the post that is opinion falls under the second kind, where it must be clear whose opinion it is.